**`requiresUserInteraction` in scheduled tasks**

`requiresUserInteraction` is a marking on an MCP (Model Context Protocol) tool that makes the tool prompt on every call. The prompt has no always-allow option. In Claude Code Desktop, this means a scheduled task whose runs call such a tool stalls each time, and you have to answer the prompt in the run's session.